**Q: I sent two tasks to my Claude Managed Agents session. One became a workflow run, the other didn't. Did I miss a flag on the request?**

You didn't miss anything. A workflow run (the background execution of a multi-agent program the agent writes) has no API call of its own. You describe the work in a `user.message`, and the agent determines whether to start a run and when. Your influence is through wording: say in that message, or in the agent's system prompt, which situations call for a run.

Permission policies won't give you a gate here either. They govern the tools that the run's agents call, and the act of starting a run falls outside them. Managed Agents is in beta, and dynamic workflows require the `multiagent_20261001` type, unavailable on Amazon Bedrock.